**The identical Helm values work on one cluster and fail IP validation on another. Both run a Claude Platform MCP tunnel to a Kubernetes Service. What could differ?**

Likely the Service CIDR, the range a cluster assigns Service IPs from. Some managed Kubernetes distributions allocate it outside RFC1918, while the MCP tunnel proxy (research preview on Claude Platform) dials only RFC1918 addresses by default. Check the failing cluster:

```bash
kubectl get svc kubernetes -n default -o jsonpath='{.spec.clusterIP}'
```

If the returned address falls outside `10.0.0.0/8`, `172.16.0.0/12` and `192.168.0.0/16`, find that cluster's Service CIDR and add it to `upstream.allowed_ips`. The setting replaces the default ranges, so keep the private ranges your other upstream MCP servers use in the same list.